**Most turns are quick, a few stall for up to half an hour**

For that traffic pattern on Claude Sonnet 5.5, Anthropic measured an option cheaper than the 1-hour prompt cache. With stalls of 6 to 32 minutes before one turn in twenty, it saved 13% to 20% per run; before one in ten, 3% to 10%. The advantage reversed when all turns followed a wait of at least 6 minutes. The option is keep-alive requests, which refresh the Claude API's 5-minute prompt cache so that it outlasts the wait.